**Q: Do I have to write the JWT-for-token swap and refresh loop myself when a CI job calls Anthropic's Admin API through federation? I've done that by hand for other providers.**

No. Set the variables for your `org:admin` federation rule and construct the SDK client with no arguments. The SDK or `ant` CLI performs the exchange and refreshes before expiry.

```bash
export ANTHROPIC_FEDERATION_RULE_ID=fdrl_...       # the org:admin rule
export ANTHROPIC_ORGANIZATION_ID=<org-uuid>
export ANTHROPIC_SERVICE_ACCOUNT_ID=svac_...       # optional
export ANTHROPIC_IDENTITY_TOKEN_FILE=/path/to/jwt  # or ANTHROPIC_IDENTITY_TOKEN
```

The optional service account ID is the rule's target service account. Supply the JWT as a file path or through `ANTHROPIC_IDENTITY_TOKEN`. Your job does keep one duty: a JWT with a `jti` claim is accepted once by default, so write a fresh one to the file before each new process and each refresh.